**Worked example: from a hardness finding to D5 and D7**

The root-cause-capa skill in the Claude for Manufacturing plugin drafts 8D reports, the eight-discipline format (D1 to D8) that many customers require by contract. Its 8D reference states candidate root causes as chains and gives this illustration:

`LOT-77219 hardness 232 HB against 187–217 HB required` → `tool wear accelerated across the run` → `true position drifted out at OP30`

Suppose this candidate leads the ranking and becomes D4, the root cause.

**D5, chosen corrective actions.** These deal with the problem at hand, the out-of-tolerance parts traced to LOT-77219. Every action names the link in the chain that it breaks. The scope of D5 is this specific problem.

**D7, prevent recurrence.** The scope widens from one occurrence to the whole class of problem. The reference asks for the change that leaves the failure mechanism unable to reach a part again. For a hardness cause, its matching example is incoming hardness verification on that material. Its other two examples suit other mechanisms: a controlled-print process, and a calibration alarm that actually fires.

**A complication.** Now suppose the plant had met this problem before, closed a CAPA (corrective and preventive action) on it, and the fix failed. Copying that action into D7 would be the easy draft. The skill's reference warns that putting forward an action that has already failed once is the single most predictable route to having the 8D rejected. Claude is instead told to make D7 deal with the reason the earlier fix did not hold.